**Q: Claude Desktop offers "Import as my own" and "Import sessions only." I figured "sessions only" was the normal choice for chats. Is it?**

The choice depends on who made the file. When you import a zip file in Claude Desktop for Claude for Government, the app asks whether the file is your own export. If you exported it yourself, click **Import as my own**. **Import sessions only** is for a file that someone else made.

With **Import as my own**, your conversations come along with their files and Claude's memory. Skills you saved, plugins you uploaded, and scheduled tasks also come along, turned off, if your organization allows them.